**About 500ms off Claude Code's time-to-interactive**

Roughly 500ms was cut from time-to-interactive in Claude Code 2.1.47, according to its changelog, and the gain came from deferring the execution of SessionStart hooks. Quicker file suggestions were a second performance goal of the release. Two techniques serve it, pre-warming the index at startup and session-based caching with a background refresh, and they apply to `@` file mentions.